**Decision guide: obtaining a Zoom SDK and publishing the app**

The Zoom plugin is a partner-built Claude plugin in Anthropic's knowledge-work-plugins GitHub repository. Its reference on the Zoom App Marketplace, Zoom's portal for creating, configuring and publishing apps, settles several choices that a developer faces.

**Are you using one of the Web SDKs?** If so, npm is an option. The reference names the Web SDKs as the exception to its rule about public package managers.

**Are you using the Meeting SDK or Video SDK outside the web?** Then a public package manager will not have it. The reference flags as important that these SDKs must be downloaded from the Marketplace, and that you have to be signed in to do so.

**Which platform are you building for?** The Marketplace download offers five: iOS, Android, Windows, macOS and Linux. Open the app's Download section, select the platform that matches your target and download the SDK package. A developer working on a macOS client, for instance, would select macOS there.

**Do you want the app published to the Marketplace?** Publishing involves a review. The reference describes a five-step path that opens with completing the app configuration and continues with submitting the app for review. The developer then addresses feedback and gets approved, and the app goes live as the final step.

**Is the configuration unfinished?** Complete it first, because the reference places that step ahead of submitting for review.